**Q: Once `/claim-chart` produces an invalidity chart, can I strip the disclaimer and treat the output as our contention?**

The litigation-legal skill from anthropics/claude-for-legal is written against that use. It tells Claude to put a notice at the top of every output, with the instruction "Do not drop it. Do not soften it." The notice states that the chart is a draft for attorney analysis and verification, not a filed contention, an MSJ (motion for summary judgment) brief, an opening statement, or a legal opinion. It says every mapping is a lead the attorney must verify against the source. It also describes gap detection as a starting point for discovery or a motion, not a conclusion about the merits.